**Sending extra `anthropic-beta` header values for one agent**

Requests for a Claude Managed Agents agent managed by the Anthropic Terraform provider always carry `managed-agents-2026-04-01` in the `anthropic-beta` header, together with the provider's own beta values. To send more values for a particular agent, list them as strings on that agent's resource. Changing only that list is an in-place update. The argument is `betas`, and it belongs to `anthropic_beta_agent`.